A commercial lawyer at a retail chain reads a supplier's draft that points to a web policy the supplier can rewrite alone, promises data will be "anonymized" without saying how, and comes from a company that also serves rival chains. He wants firm stances on record.

The cold-start interview in the commercial-legal plugin (Anthropic's claude-for-legal repository), which writes the team's practice profile, offers a stricter AI/ML training rights position for each problem. On implicit grants via privacy-policy incorporation, he can refuse if the policy can change unilaterally. On the anonymization standard, he can require a named one, GDPR Recital 26 or HIPAA Safe Harbor, rather than accept an undefined "anonymized". On competitive contamination, he can require a competitive-isolation commitment when the vendor serves competitors. These are options: the interview also offers looser answers on each, including "don't care".